One formatting error in JSON, the structured data format that feeds its backend automations, could break entire workflows at the neobank bunq. That risk shaped the bank's search for an AI model, which had to reason through complex, multi-step investigations and also produce precise structured outputs. Anthropic's customer story on bunq reports that the bank uses Claude for this job, generating outputs such as error-free JSON for those automations.